**From the open web to the context window: a textbook passage on Claude's web tools**

Consider a user who asks an assistant built on the Claude API to compare this season's train timetables. Answering requires finding pages and reading them. Web search does the first job and web fetch does the second. Both execute server-side, so the application never issues a query or downloads a page itself: Claude handles queries, fetching and result processing once the tools are present in the request. Each entry in the `tools` array is short, consisting of a dated type and a name.

```json
[
  { "type": "web_search_20260318", "name": "web_search" },
  { "type": "web_fetch_20260318", "name": "web_fetch" }
]
```

The date in the type matters because capabilities arrive with versions. Dynamic filtering is one example. Results that enter the context window, the text Claude works from, consume tokens whether or not they are relevant. Under dynamic filtering, Claude writes code and executes it to filter the search results before they get that far, which improves both accuracy and token efficiency. It is supported by `web_search_20260209`, `web_fetch_20260209` and later versions, on Claude 4.6 and later models, with Fable and Mythos among them.

Cache control is a second example. Starting with `web_fetch_20260309`, the fetch tool accepts `use_cache: false`, which skips the fetch cache. A seasonal timetable rarely calls for it. A live departures board does, because that page changes quickly, and so does a user's explicit request for fresh content. Outside those two cases, the option should be left unused.